**My research-agent container printed an answer and quit. I assumed it always started a web server. Did it crash?**

No, that is the intended one-shot behavior of the container in the Claude Cookbook recipe "Hosting your agent", which packages a Python Claude Agent SDK research agent. The startup script `entrypoint.sh` looks for a `serve` argument. When there is none, `run_once.py` takes over, calls `research_agent.agent.send_query()` with the value of `$PROMPT`, and exits with code 0. This command follows that path, since nothing comes after the image name:

```bash
docker run --rm --env-file hosting/.env \
  -e PROMPT='What is the Claude Agent SDK, in one paragraph?' \
  research-agent
```

No server, session or state is involved in this mode. The long-lived HTTP server belongs to the recipe's Tier 1b.